**Does `drop_block_probe.py` protect me from testing junk captures, or is that all on me?**

The probe, which replays captured Claude API requests to find preserved-thinking breaks (replayed `thinking` blocks invalidated by edits to earlier history), offers three safeguards. First, a dry run sends nothing and prints how many thinking blocks it will replay:

```text
python3 shared/preserved-thinking-migration/drop_block_probe.py captures/ --dry-run
```

Second, it warns when a conversation's maximum replayed-thinking count is zero, meaning no request in that conversation gave the check anything to verify. Third, it prints the model ids found in the capture. Reading them is your job: blocks minted by a model without preserved thinking can never show a prefix break, so confirm that the ids match your target model.